**Is there a request-level flag that makes Claude send tool arguments without holding them back? I can't find one among the top-level parameters.**

The switch lives inside each tool definition. In the Claude API the feature is called fine-grained tool streaming, and it takes two steps. First, add `eager_input_streaming` with the value `true` to every user-defined tool whose input should flow unbuffered. Second, enable streaming on the request itself. A tool fragment in Python looks like this:

```python
{"name": "make_file", "description": "Write text to a file",
 "eager_input_streaming": True, "input_schema": {...}}
```

Plan for one consequence before shipping: the API skips validation for input delivered this way, so your client may end up with JSON that is incomplete or malformed.